**`evaluated_permission` decides how a tool call is handled**

`evaluated_permission` on a tool-use event steers a Claude Managed Agents (beta) client that follows dynamic workflow runs. With `allow`, a custom tool call is answered on arrival, and a 400 refusal is logged without stopping the loop. With `ask`, an `agent.tool_use`, `agent.mcp_tool_use` or `agent.custom_tool_use` waits indefinitely for the client. The `ask` branch denies when unattended and must not approve everything, which would turn `always_ask` into always allow. The Python SDK `allow` branch, with a developer-written `call_tool`:

```python
case "agent.custom_tool_use" if event.evaluated_permission == "allow":
    result = call_tool(event.name, event.input)
    try:
        client.beta.sessions.events.send(
            session.id,
            events=[{
                "type": "user.custom_tool_result",
                "custom_tool_use_id": event.id,
                "content": [{"type": "text", "text": result}],
            }],
        )
    except anthropic.BadRequestError as error:
        print(f"Answer to {event.name} refused: {error.message}")
```